**`attribution.commit` (Claude Code setting)**

`attribution.commit` is a string that sets the attribution text Claude Code adds to git commits, trailers included. It can live in any settings file. This example swaps the default trailer for a custom line and a custom `Co-Authored-By` trailer:

```json
{
  "attribution": {
    "commit": "Generated with AI\n\nCo-Authored-By: AI <ai@example.com>"
  }
}
```

An empty string hides commit attribution. Claude is told that your own attribution instructions, such as a CLAUDE.md rule, take precedence over this line unless it is set in managed settings.